Picture a request that offers Claude both an inventory lookup handled by your application and a sandbox for running scripts, and Claude calls the two at once. The response you get back lists the sandbox call with nothing reported for it yet. Reply with the `tool_result` block for the inventory lookup, and the missing output shows up in a later response. This ordering is how the Claude API's code execution tool behaves when it is called alongside client tools. Without a client tool call in the turn, its results come back inside the same request.